Home brewers keep one long conversation per batch with a brewing-log assistant on Claude Fable 5.1. When a thread grows large, the app replaces its oldest twenty turns with a short recap and keeps the recent ones as they are.

Summarizing older turns in place is an edit to history. It fails the Claude API's prefix check, under which a thinking block passes only if everything before it is unchanged, and it invalidates the prompt cache from the edit onward.

The simplest fix is to stop trimming in the app and let server-side compaction or context editing do it. If the developer still wants to compact on the client, one approach is to replace the whole history with one summary message plus the new user turn, and nothing else. No thinking blocks carry over, so nothing fails, and Claude Fable 5.1 thinks afresh on the compacted conversation.